Subtitle editors paste film dialogue into a tool that has Claude Sonnet 5.6 shorten each line to fit the screen. The prompt runs the editing rules, a plot summary and the dialogue together, and dialogue is full of lines like "Stop. Start again." Nothing in the prompt shows where the rules end and the script begins.

XML tags resolve this kind of ambiguity in Claude API prompts. They help current Claude models parse complex prompts unambiguously, and they are most useful when instructions, context, examples and variable inputs appear together. Wrapping each type of content in its own tag reduces misinterpretation:

```xml
<context>
The film is a courtroom comedy. {{PLOT_SUMMARY}}
</context>
<input>
{{DIALOGUE}}
</input>
<instructions>
Shorten each line of dialogue while keeping its meaning.
</instructions>
```